**Requirements for `claude mcp add --web`**

`claude mcp add --web`, the Claude Code command that adds a remote MCP server to a claude.ai account as a connector, works only with a claude.ai login and a recent enough Claude Code release. The minimum version depends on the plan:

- Pro, Max, or Ultra: v2.1.330 or later
- Team or Enterprise: v2.1.332 or later

A Team member running v2.1.331, for example, does not meet the requirement, while a Max subscriber on that same version does.